An event coordinator's day is a chain of small chores: find a venue's message, answer it, see whether it was opened, put a walkthrough on the calendar, remember to chase a silent caterer, and ask a colleague's opinion on a quote. She wonders how much of this she could do without leaving Claude.

The Superhuman Mail plugin's listing in the Claude marketplace covers each step. It says users can, from Claude, search their inboxes and calendars, draft replies, check Read Statuses, send email, schedule events, get reminders to follow up, add reusable Snippets, and comment on emails with their team. Read Statuses concern whether recipients have opened a message; the listing's example is "who hasn’t opened the exec dinner invite yet?" The plugin works across Gmail, Outlook and Google Calendar.